**What the set-aside eval tasks are for**

Tasks held out of an eval while faster Claude API configurations are being compared get used at the end. On them, the two chosen results run again alongside the current setup, known as the baseline, and up to two ties per result, all together in a single fresh full pass. The held-out tasks are used only where the search set any aside. This pass is the final re-run of a measured latency search.